A Claude Cowork user who wants a Skill (a reusable instruction file for a specific task) to run by itself, say at 9am each weekday, can ask Claude to arrange this from any conversation. Claude then runs the prompt at the chosen time with no manual start, and everything the user has connected is available to that run. The feature that provides this is called scheduled tasks.